**Why do my Claude API thinking blocks have a signature but no text?**

*I turned on thinking and the blocks do come back, but the thinking field is blank every time. Is my request broken?*

Your request is most likely fine. The `display` setting inside the `thinking` parameter controls what a thinking block shows, and many Claude models default to `"omitted"`. That value returns each thinking block with its signature and no text. To get readable text, add this field to your existing `thinking` object:

```json
"display": "summarized"
```

The default varies by model, so check it for the model you call, especially if you recently switched from one that returned text without this setting.